Tomás switches between a small hobby project with one MCP server and a work project with a dozen. He wants every tool loaded from the start when there are few, and held back once their definitions take up real space.

In Claude Code, `ENABLE_TOOL_SEARCH` controls MCP tool search, which defers MCP tools instead of loading all of them upfront. It accepts these values:

- Unset or `true` defers MCP tools, except in certain cases that keep tool search off.
- `false` loads all tools upfront.
- `auto` turns tool search on once tool definitions reach 10% of the context window.
- `auto:N` sets a custom threshold.

Tomás thinks 10% is too generous, so he picks 5%:

```bash
export ENABLE_TOOL_SEARCH="auto:5"
claude
```

Adding the `export` line to `~/.zshrc` applies the threshold to every session.